**Q: We've been burned by eval harnesses that leak state between tests or clobber good recordings. How does the commerce-builder live executor handle that?**

The live executor in the runner built by `/author-commerce-evals` (commerce-builder plugin, anthropics/commerce-agents) gives every case a fresh agent, backend and memory store. An errored run never overwrites an existing recording. For each case it writes a JSON outcome holding the transcript, tool calls with their results, `ui` events with payloads, per-turn timings and the end state, which is the cart and memory or the change ledger. Cases run concurrently, with client retries and backoff, and any case can run several trials against a pass threshold. Injection cases seed their hostile listing into an eval-time backend or overlay.